**Is there any way to summarize a long Claude conversation without invalidating the thinking in the recent turns I keep?**

Yes, in beta. On-demand compaction (`compact-2026-09-04`) gives compaction an append-only form under preserved thinking, meaning that the `thinking` blocks in the kept turns remain valid. A compaction request carries the beta header and this field:

```json
"compaction": {"type": "summarize"}
```

The header also goes on every request that carries the resulting `compaction` block. This form is offered on the Claude API, Claude Platform on AWS, Google Cloud Vertex AI, Microsoft Foundry and Claude in Amazon Bedrock (`bedrock-mantle`). Platform support alone is not enough, because the supported models differ by platform. If the docs don't list your model on your platform, treat the form as unavailable.